**Q: I opened an agent.yaml in Anthropic's financial-services repo and the system field points at a file. Can I post that to the API as it stands?**

It needs resolving first. The `agent.yaml` manifests in the anthropics/financial-services managed-agent templates use the real `POST /v1/agents` field names, plus a few conveniences that the deploy script, `deploy-managed-agent.sh`, resolves. The `system` field has two such forms:

```
system: {file: ../../plugins/agent-plugins/<slug>/agents/<slug>.md, append: "..."}
system: {text: "..."}
```

The first becomes `system: "<inlined contents + append>"`, that is, the file's contents inlined and followed by the appended text. The second becomes `system: "<text>"`, the given text as a plain string.